A proxy that handles Claude Code traffic can group API requests by session without parsing each request's body. The header that makes this possible came with Claude Code 2.1.86 and is named `X-Claude-Code-Session-Id`. Debugging timeouts is a different job with its own header: two releases before, Claude Code 2.1.84 began putting `x-client-request-id` on API requests for that purpose.